A team with no special constraints that needs a first model for its Claude Platform project has a recommended starting point for most workloads: Claude Opus 5.6. Long-running agentic coding and knowledge work are what the model was designed around. On lifecycle, December 21, 2026 was its release day, when it was marked Active as the latest Opus model, and retirement will not happen before December 21, 2027. Requests on the Claude API select it with the model ID `claude-opus-5-6`.